Sofia runs an MCP server that works with code repositories, and it needs the user's GitHub username before it can continue. She wants the client to show a small input form with one mandatory field.

The Model Context Protocol 2026-07-28 schema covers this with form-mode elicitation, in which a server requests non-sensitive information from the user through a form in the client. The method is `elicitation/create`. In the parameters, `mode` is `"form"`, `message` tells the user what is being requested, and `requestedSchema` describes the fields, with mandatory ones listed under `required`:

```json
{
  "method": "elicitation/create",
  "params": {
    "mode": "form",
    "message": "Please provide your GitHub username",
    "requestedSchema": {
      "type": "object",
      "properties": {
        "name": {
          "type": "string",
          "title": "GitHub Username",
          "description": "Your GitHub username"
        }
      },
      "required": ["name"]
    }
  }
}
```